A freelance translator has been asking Claude about her income and wonders whether those conversations train the model and where the numbers end up.

For Personal Finance (beta; Pro, Max, and Ultra plans; US only), the training answer depends on where she chats. Conversations in the Personal Finance hub aren't used to train Anthropic's models. For anything she shares with Claude outside the hub, her privacy settings apply.

Her financial data is used to respond to her requests. It appears in the conversation and stays in her chat history until she deletes the chat, subject to Anthropic's data retention practices. The service providers that host Claude for Anthropic also handle bank data. Plaid, the network that connects Claude to her bank, handles it under its own terms and privacy policy.